**Our nightly automation talks to Anthropic's Admin API from a CI runner. Will it be affected once we restrict IPs? We have one Claude Platform org and one Claude Enterprise org.**

It depends on the key, and the rule is the same for both organization types. The IP allowlist, which is in beta, covers the Admin API and the Compliance API when they are called with a key that covers only that organization.

If your automation uses such a key, Anthropic compares each request's public IP address with that organization's list and denies the request when the address isn't allowed. Add the CI runner's public address to the allowlist of the organization that the key belongs to, keeping in mind that the Claude Enterprise organization has its own list.